Pulling the list of compliance activities and replying to a review case are granted separately on Claude Platform on AWS, though CloudTrail records either call as a Management (control-plane) event. A principal that replies sends `POST /v1/compliance/review/cases/{id}/respond`, and its AWS IAM policy must allow `aws-external-anthropic:RespondToAccountComplianceReviewCase`. One that fetches activities sends `GET /v1/compliance/activities`, for which the matching action is `aws-external-anthropic:ListComplianceActivities`.